**I've got the page text in a variable. How should I lay out the prompt so Claude summarizes it, and does the instruction go before or after?**

The Claude Cookbook recipe for summarizing web pages with Claude Haiku puts the page first, wrapped in `<content>` tags, and the instruction after the closing tag. Both go into a single user message. In Python, with the fetched page stored in `page_content`:

```python
prompt = (
    f"<content>{page_content}</content>Please produce a concise summary of the web page content."
)
messages = [{"role": "user", "content": prompt}]
```

The tags mark where the page starts and ends. The resulting `messages` list is what you pass to `client.messages.create` in the Anthropic Python library, with the model `claude-haiku-5-5`.